**My Claude Code background session finished and is waiting for my next message. Shouldn't its state be `blocked`?**

It reads `done`. In `claude agents --json` output, `done` means the last turn completed what you asked and the session can take your next prompt, whether its process is still alive or not.

`blocked` is reserved for a session that can't continue without something from you: an answer to a question it asked, a permission or sandbox decision, a fix for an error only you can clear (an expired login, for example), or its first prompt if you started it with none. When the wait is an open prompt in a live process, `waitingFor` names it. Agent view and its background sessions are in research preview.